An engineer who came from embedded programming built a vending-machine restocking planner, and he habitually converts text to raw binary before sending it anywhere. The planner calls Claude, and its `anthropic` Python SDK is about to go from 0.x to 1.x.

Values of type `bytes` need review in two places. The first is `body=` on `client.get`, `post`, `put`, `patch` or `delete` calls, where the value may be a `b"..."` literal, the result of `.encode()`, or a bytes variable. The second is header maps: `default_headers`, `extra_headers` and `ANTHROPIC_CUSTOM_HEADERS`.

```bash
rg -n -F "body="
rg -n -F -e "default_headers" -e "extra_headers" -e "ANTHROPIC_CUSTOM_HEADERS"
```

Header maps get a second check for duplicate casings, meaning the same header name written with different capitalization. For `body=` matches that use a variable, he traces it back to see whether it holds `bytes`.